**`maxResultSizeChars`**

`maxResultSizeChars` is an `int | None` field, default `None`, on the Python Agent SDK's `ToolAnnotations` class. It sets the number of characters up to which Claude Code keeps that tool's text result inline in the conversation instead of saving it to a file. The highest value is 500,000. Results containing images aren't affected by it. The typed field requires Python Agent SDK 0.2.140 or later, and versions 0.1.55 through 0.2.139 accept it as a keyword argument.

```python
from claude_agent_sdk import ToolAnnotations

ToolAnnotations(maxResultSizeChars=500000)
```